After several failed startups, a graduate student finally fixes the mistake in his gateway's settings. He restarts it and gets a new error about a name already being taken.

The openshell-policy project in Anthropic's claude-quickstarts repository ran into this on NVIDIA OpenShell 0.1.2. It let the gateway fail at startup a few times, fixed the config and restarted. Startup failed again:

```
failed to create extractor container …: Conflict. The container name "/openshell-supervisor-extract-1-0" is already in use
```

A stopped extractor container from an earlier attempt had been left behind, and it held the name that the new start needed. It had to be removed by hand, which is the student's fix too: delete that stopped container, then start the gateway. The project's ISSUES.md expected the extractor container to be removed on failure, or reused or replaced on the next start.